An app developer's Bluetooth program runs on a Cardputer-Adv, but neither her iPhone nor her desktop app ever lists the device. According to the m5-onboard skill in Anthropic's cwc-makers plugin, BLE peripherals on the Cardputer-Adv (ESP32-S3) require the NVS setting `boot_option=2` plus a custom `main.py`. UIFlow's default, `boot_option=1`, starts a background Flow-pairing BLE advertise that wedges the NimBLE controller. After that, calls like this one from user code fail with OSError(-519) "Memory Capacity Exceeded", whatever the payload shape:

```
gap_advertise(adv_data=...)
```

The device then advertises with empty AD fields, which iOS and the desktop Claude Buddy app filter out. Reshaping the payload does not help. The skill's `install_apps.py` sets `boot_option=2` automatically when the bundle ships a root `main.py`.